Before saving the Enterprise Frontier Safeguards beta on a Claude Platform on AWS workspace, expect one irreversible side effect and one prerequisite. The prerequisite is an enabled Compliance API, without which Anthropic rejects the save. The reason lies in the side effect: enabling EFS switches on a record of Anthropic personnel access to covered data, if it isn't active for the workspace yet, and that record can't start while the Compliance API is off. It's called Access Transparency, and once on it stays on.